Teams at Fatima's research lab run long test suites through Claude, and she wants to know how much extra time a slow turn gets once a runner's restart delay has expired.

On a Claude Code self-hosted runner (self-hosted environments are in public beta on Team and Enterprise plans), `--defer-shutdown-max-min <n>` postpones the drain, the runner's graceful shutdown. It requires Claude Code v2.1.238 or later. When the `n` minutes run out, a period called the post-release grace begins. It lasts 75 seconds at defaults. If `--drain-wait-sec` is above 60 seconds, it lasts `--drain-wait-sec` plus 15 seconds instead. When the grace ends, the runner drains the sessions it still holds, and the control plane requeues each one to another runner right away.

Fatima sets `--drain-wait-sec 120`, which gives a 135-second grace. She then sizes the host's stop timeout from the figure that the runner prints at startup.